An eval that appears to have cost nothing on every case should be read as missing data. When the runner omits a field, the claude-api skill's full report viewer (built by `build-report.mjs`) ends up with a whole column of `$0.000` or `0`. This symptom shows up in the perf columns, and each of them should be checked for non-trivial values before the report is shared.